To inspect one of a tunnel's CA certificates from a shell, set `TUNNEL_ID` to the `tnl_...` ID, `CERTIFICATE_ID` to the `tcrt_...` ID and `ANTHROPIC_API_KEY` to your key, then run:

```bash
curl https://api.anthropic.com/v1/tunnels/$TUNNEL_ID/certificates/$CERTIFICATE_ID \
    -H 'anthropic-version: 2026-10-21' \
    -H 'anthropic-beta: mcp-tunnels-2026-06-22' \
    -H "Authorization: Bearer $ANTHROPIC_API_KEY"
```

This curl command calls the Get Tunnel Certificate endpoint of the Claude Tunnels API. Keep the `anthropic-beta` line, which that API requires; it is a research preview and can change with no deprecation period.